**PHP SDK, tool runner. Need one extra field on the result sent back to Claude. Option or flag?**

Neither. The PHP tool runner (beta) gives you no callback for altering the `tool_result` block it generates. To add a field such as `cache_control` for prompt caching, assemble the block yourself. Here `$block` is Claude's tool call from `$message->content`, and `$searchDocuments` is your tool:

```php
$toolResults[] = [
    'type' => 'tool_result',
    'tool_use_id' => $block->id,
    'content' => $searchDocuments->run($block->input),
    'cache_control' => ['type' => 'ephemeral'],
];
```

Then hand the array to `$runner->pushMessages()` as the content of a user message, preceded by the assistant message. Because you call `run()` yourself and `pushMessages()` cancels the runner's automatic append for that turn, your version is the one that enters the conversation.